**TRES Finance: which mutation labels an address with a contact name, and what arguments does it take?**

Use `setCustomAccountName`. Its `identifier` argument is the blockchain address and `labelValue` is the name you want shown for it, both typed `String`. This is the form used by the tres-import-contacts skill in the TRES Finance plugin for Claude Code, which asks for `accountIdentifier` and `displayName` back under `accountTxsSummary`:

```graphql
mutation SetContactName($identifier: String, $labelValue: String) {
  setCustomAccountName(identifier: $identifier, labelValue: $labelValue) {
    accountTxsSummary {
      accountIdentifier
      displayName
    }
  }
}
```

The variables look like this:

```json
{
  "identifier": "<the address>",
  "labelValue": "<the contact name>"
}
```

Tags are not part of this call; the skill sets them with a separate mutation.